Revoke first, then add: that order applies when setup for a Claude Enterprise MCP tunnel rejects your certificate authority (CA), a new one is needed, and no install depends on the rejected one. An Owner does the revoking, which frees space on a tunnel limited to two CAs. The failure that leads here is `the CA that you supply is not usable`, and the text after those words tells you which requirement the CA missed.